Claude Motion, Claude's feature for making short animations, is a beta available on two plans: Team and Enterprise. Its default state differs between them. Team plans have it switched on from the start. Enterprise plans have it switched off, and it stays that way until an owner enables it under Organization settings > Artifacts.